**Book-length travel guides in a single response**

A regional tourism board produces one very long guide per district and submits them as batch requests. On Claude Sonnet 5.5, the developer sent the `output-300k-2026-03-24` beta header, which raises the output limit for batch requests, and set `max_tokens` above the standard limit. Would the same setup carry over to Claude Sonnet 5.6?

It would not. Extended batch output isn't available on Claude Sonnet 5.6, and the header has no effect there. A request whose `max_tokens` (`maxTokens` in Java and PHP, `MaxTokens` in C# and Go) exceeds the standard limit returns an error.

The developer lowers `max_tokens` to fit within the standard limit and requests each guide chapter by chapter. Thinking also counts toward `max_tokens` on Claude Sonnet 5.6, which matters when sizing the chapters.